**Entering plan mode**

Plan mode, in which Claude Code researches and proposes changes before starting the work, can be selected at launch with the `--permission-mode` flag:

```bash
claude --permission-mode plan
```

Inside a running session there are two more ways in: press `Shift+Tab`, or prefix a single prompt with `/plan`. Those two apply unless `/plan` opens a sidebar in your session, which can happen with Claude Code v2.1.346 or later in fullscreen mode in a terminal at least 110 columns wide.